**Section: From Leadership Training to AI Workforce Transformation**

Section is a small professional services company based in North America. Anthropic's customer case study describes it as an AI workforce transformation company, a firm whose business is helping companies and individuals get proficient, confident and effective with AI. It uses Claude through the Claude Platform.

The company began in a different line of work. It was founded nearly six years before the case study was written, as a leadership training provider building "the business school of the future." The change of direction came in early 2023, after CEO Greg Shove started exploring generative AI. Shove compared what he saw to an earlier moment in his career: "I quickly realized that AI was a technological shift akin to the early internet, which at the time was a huge boon to my career." He recalled telling his staff, "We'll be infusing AI into every aspect of our business, from optimizing internal operations to completely reimagining our learning experience."

Over the two years before the case study, Section's offering grew into three kinds of client work. It helps companies build their AI transformation plans, it upskills their workforces on AI (that is, trains employees to use it), and it redesigns high-impact workflows to leverage AI.

Claude has three roles in that business. Section uses it to inform and develop AI upskilling programs, to advise clients on AI transformation, and to power ProfAI, the company's AI coach. The case study describes Section's approach as starting with a fully AI-powered workforce internally and extending to the integration of AI in all of its products and services.